A theater company's developer is used to sending small API updates: name one field, and everything else stays put. She drafts a Terraform block for the box-office Slack channel the same way, listing only new instructions for Claude.

Terraform treats omissions differently. A direct Claude Tag API request leaves an omitted setting unchanged. The resources `anthropic_beta_claude_tag_slack_channel` and `anthropic_beta_claude_tag_slack_workspace` require `settings`, and they clear each of these five that is left out: `enabled`, `instructions`, `model`, `environment_id` and `guest_policy`. Applying `settings = {}` clears all five.

After clearing, the channel or workspace inherits that setting, and the stored value can't be recovered. She should declare every one of the five that the channel must keep.

One case fails instead: an apply that would clear a restricted runner pool's ID returns `runner_pool_restricted` and stores none of that resource's changes. Claude Tag's API is in beta, for Claude Enterprise organizations only.